**A site loads fine from Claude Code in my local terminal, but in a cloud session it's refused and the certificate looks wrong. Is my Wi-Fi or VPN to blame?**

Your own network isn't the cause of a host-not-allowed error. Claude Code cloud sessions and cloud scheduled tasks run inside a sandboxed VM, and the outbound traffic through the session's network is filtered to the cloud environment's allowlist of hosts. Local CLI sessions are outside this policy, which explains why your terminal reaches the site.

The odd certificate has the same origin. Cloud sessions send outbound traffic through a proxy that enforces the network policy. A TLS certificate that doesn't match the destination's real one means that this proxy terminated the connection, not the destination.